# Comparing the three arguments of `anthropic_beta_tunnel`

In the Anthropic Terraform provider, `anthropic_beta_tunnel` manages an MCP tunnel through which Anthropic reaches MCP servers in a private network. It has no required arguments and three optional ones, and editing them has very different consequences.

| Argument | Type | Purpose | Key behavior |
|---|---|---|---|
| `betas` | List of String | Extra values for the `anthropic-beta` header | Changing only this list updates the resource in place |
| `deletion_protection` | Boolean | Makes Terraform refuse to destroy or replace the tunnel | Defaults to `true` |
| `display_name` | String | Human-readable name, 1-255 characters | Changing it replaces the tunnel |

**`betas` is additive.** Its values are sent alongside `mcp-tunnels-2026-06-22`, which always goes in the header, and alongside the provider's own `betas`. Should the API stop accepting one of the values, correct the list and then run:

```shell
terraform apply -refresh=false
```

**`display_name` cannot be updated in place.** A new name makes Terraform destroy the tunnel and create another. The replacement has a new `id`, a new `domain` (the Anthropic-assigned hostname) and a new token, and it starts with no certificates.

**`deletion_protection` guards against exactly that.** Destroying or replacing a tunnel archives it, and while this argument is `true` Terraform refuses to do either, so a rename is refused by default. To permit a destroy or a replacement, set `deletion_protection` to `false` and apply that change first.

A configuration that sets only a name, using example values, leaves protection on:

```terraform
resource "anthropic_beta_tunnel" "example_beta_tunnel" {
  display_name = "Internal MCP servers"
}
```